A developer at a ticketing marketplace registered an address for Anthropic's alerts last week and closed the terminal. Now he wants to prove that incoming messages are real, so he fetches the registration to find the verification value. It isn't in the response.

The value is `signing_secret`, part of an endpoint in organization webhooks (beta, Claude API). It carries the prefix `whsec_` and is created together with the endpoint. A handler uses it with any Standard Webhooks library to verify a delivery's signature.

Just two responses contain it: the one that creates the endpoint and the one that replaces the secret. Getting or listing endpoints under `/v1/organizations/webhooks` doesn't reveal it. To obtain a secret now, he replaces it, using an Admin API key for example, and saves the new value securely from that response. His setup script should store it at creation in future.